**Decision guide: choosing a skill in Klaviyo Skills – Automations.app**

The Klaviyo Skills – Automations.app plugin for Claude divides Klaviyo work among separate skills. The four questions below match a need to a skill, following the descriptions in the plugin's marketplace listing.

**Is the need a ranked set of fixes for the account?**
Use `klaviyo-account-audit`. Its inputs are sanitized settings and aggregate reports from a Klaviyo account, and its purpose is to prioritize flow, consent, deliverability, and reporting fixes.

**Has email delivery or engagement changed?**
That case calls for `klaviyo-deliverability`, which diagnoses changes in Klaviyo email delivery and engagement. The evidence that it uses consists of redacted reports, branded sending-domain status, and suppression and complaint signals. The audit skill also touches deliverability, but as one of four categories of fixes to prioritize, whereas this skill is devoted to diagnosing a change.

**Does a campaign or newsletter need writing?**
Choose `klaviyo-campaign-drafts`. It drafts a Klaviyo email campaign or newsletter, and the draft covers copy, targeting, exclusions, dynamic fallback and pre-send QA, meaning quality checks made before the message goes out.

**Will both email and SMS be used?**
Turn to `klaviyo-email-and-sms-coordination`, which plans coordinated Klaviyo email and SMS touches. It does so without treating channel permissions or frequency controls as interchangeable between the two channels.

The verbs in the four descriptions separate the skills quickly. One audits and prioritizes, one diagnoses, one drafts, and one plans across two channels.